**Q: Nightly script runs `claude plugin update`. Does it fail when there's nothing new?**

Normally it succeeds. When the marketplace has no newer version, Claude Code prints a message such as `formatter is already at the latest version (1.0.0).` and exits `0`.

The exception involves dependencies. For a plugin already at its latest version, the command can retry an unfinished dependency install in its cached copy. If that retry fails, the output is `Failed to update plugin "formatter@my-marketplace"` with the reason, and the exit code is `1`. Before Claude Code v2.1.287, the command reported the latest version without retrying. This differs from `claude plugin enable`, which exits `1` when the plugin is already enabled.